**Q: Why is `tool_use_result` typed `unknown` in the TypeScript Agent SDK? Isn't it just the string the model saw?**

It isn't that string. When an `SDKUserMessage` carries a `tool_result` block, `tool_use_result` contains the structured output object the tool produced, as opposed to the text that went to the model.

No single type fits because each tool has its own output shape. To know which one you're holding, look up the matching `tool_use` block and read the tool it names. For the `Agent` tool the object is an `AgentOutput`, while an MCP tool's result can include members such as `resourceLinks` (Agent SDK v0.3.257 or later) or `structuredContent`. The SDK's tool output types describe the shapes for the built-in tools.